The authorization library in a podcast-merchandise storefront has two switches, both off by default. One adds a one-time proof between starting a request and redeeming its code, and the other submits parameters from the server first. The developer, adding customer-paid Claude usage, asks which to enable.

For Linked billing on Claude Platform OAuth, both are needed. The first is PKCE (RFC 7636), required with `S256` on every authorization request, whatever its purpose. A missing PKCE challenge produces `invalid_request`, and a `code_verifier` that doesn't match at the code exchange produces `invalid_grant` and uses up the code. The second is pushed authorization requests (RFC 9126), which are required for Linked billing. The storefront's back end posts its authorization parameters to `https://auth.claude.com/v1/oauth/par` and receives a `request_uri` for the browser redirect.

The service is in beta, so parameters can change and production use might not be appropriate.